**The Documentation Checklist for releasing a command**

The Documentation Checklist in the plugin-dev command-development skill lists twelve items to confirm before a Claude Code slash command is released. Two of them concern YAML frontmatter fields, `description` and `argument-hint`, and the rest cover examples, errors, versioning and the README.

```markdown
- [ ] Description in frontmatter is clear
- [ ] argument-hint documents all arguments
- [ ] Usage examples in comments
- [ ] Common use cases shown
- [ ] Error messages are helpful
- [ ] Requirements documented
- [ ] Related commands listed
- [ ] Changelog maintained
- [ ] Version number updated
- [ ] README created/updated
- [ ] Examples actually work
- [ ] Troubleshooting section complete
```